The Voluum plugin for Claude lists five bulk CSV tools. Two are for creation, `bulk_create_landers_csv` and `bulk_create_offers_csv`. The other three are for updates: `bulk_update_campaigns_csv`, `bulk_update_landers_csv` and `bulk_update_offers_csv`. Landers and offers thus appear in both groups, while campaigns appear among the listed bulk update tools. Voluum is the performance-marketing tracking and analytics platform that the plugin connects to Claude.